`created_by`, `key_type`, `principal` and `scope` are fields of the `APIKey` object that the Claude API's Update API Key endpoint returns. In the example response, `created_by` has a `user_`-prefixed `id` and type `"user"`, `key_type` is `"user"`, `principal` has type `"user_actor"` and a `user_id`, and `scope` has type `"workspace"` and a `wrkspc_`-prefixed `workspace_id`.

```json
{
  "created_by": {
    "id": "user_01WxYzAbCdEfGhJkMnPqRsTu",
    "type": "user"
  },
  "key_type": "user",
  "principal": {
    "type": "user_actor",
    "user_id": "user_01WxYzAbCdEfGhJkMnPqRsTu"
  },
  "scope": {
    "type": "workspace",
    "workspace_id": "wrkspc_01AbCdEfGhJkLmNpQrStUvWx"
  }
}
```